Claude Fable 5.2 pricing, per million tokens (MTok), is $8 for input and $40 for output, which undercuts its predecessor, Claude Fable 5.1. Reading from the prompt cache costs $0.20/MTok on this model, or 0.025x the input price. Cache writes have two prices: $10 for the 5-minute duration and $16 for the 1-hour duration. Batch requests are billed at $4 for input and $20 for output. The model ID is `claude-fable-5-2`.